`anthropic.BetaCloudConfigParams` holds the cloud configuration, including `Networking`, of a Claude Managed Agents environment in the Anthropic Go SDK. It is set through `OfCloud` in the `Config` union. The full call below creates an environment named `my-dev-env` whose networking is limited, with package managers and MCP servers allowed.

```go
environment, err := client.Beta.Environments.New(ctx, anthropic.BetaEnvironmentNewParams{
    Name: "my-dev-env",
    Config: anthropic.BetaEnvironmentNewParamsConfigUnion{
        OfCloud: &anthropic.BetaCloudConfigParams{
            Networking: anthropic.BetaCloudConfigParamsNetworkingUnion{
                OfLimited: &anthropic.BetaLimitedNetworkParams{
                    AllowPackageManagers: anthropic.Bool(true),
                    AllowMCPServers:      anthropic.Bool(true),
                },
            },
        },
    },
})
```